Kenji is an internal auditor at a manufacturer with a Claude Enterprise organization. He needs a nightly job to record which network ranges the organization allows, and he is unsure which kind of key the job needs and what permissions it must have.

For a Claude Enterprise organization, the Get IP Allowlist endpoint, `GET /v1/organizations/ip_allowlist`, accepts an organization-level Admin API key carrying any one of three scopes: `read:ip_allowlist`, `write:ip_allowlist` or `read:org_audit`. A scope is a named permission attached to the key. One of them is sufficient, so if Kenji's audit key already has `read:org_audit`, it can read the allowlist as it is. The endpoint is in beta, and his requests must also send `anthropic-beta: admin-ip-allowlist-2026-10-22`; without that header the call returns `404`.